**Do I have to learn new shapes for the agent and environment when creating a deployment?**

*I already call `sessions.create` on Claude Managed Agents. Moving to a scheduled deployment, I assumed the environment would be optional or described differently.*

Neither is the case. Creating a scheduled deployment (a beta feature that starts sessions on a cron schedule) requires both `agent` and `environment_id`, and the two fields take the same shapes that `sessions.create` accepts. Whatever you pass for them today carries over. In the Python SDK, the relevant arguments to `client.beta.deployments.create` look like this:

```python
agent=agent.id,
environment_id=environment.id,
```

The rest of the call supplies the deployment's `schedule` and the `initial_events` that start each run.